Sometimes an Artifact's content cannot be produced at the moment a client asks Anthropic's Compliance API for it. The remedy is to pause for the seconds stated in `Retry-After`, or to back off between retries when no such header is sent; the status for this case is `503`. An Artifact that is nonexistent, or one that the API key cannot read, gets `404` instead. Both statuses come from `GET /v1/compliance/apps/code/artifacts/{artifact_id}/content` (Download Code Artifact Content).